**Does Claude Opus 5 pick up where Claude Fable 5.2 was thinking?**

*Moving a chat from Claude Opus 5 onto Claude Fable 5.2 kept the reasoning, so I assume my overflow path in the opposite direction does too.*

The compatibility runs one way. Claude Fable 5.2 reads Claude Opus 5's thinking blocks, but Claude Opus 5 can't read Claude Fable 5.2's. When your router or fallback hands a conversation from `claude-fable-5-2` to `claude-opus-5`, the API removes those blocks before the model receives them. The request still succeeds, and you aren't billed for the dropped blocks. Design the overflow path knowing that the turns after the switch run without Claude Fable 5.2's earlier reasoning, and that the request won't fail to signal it.